Claude Tag can give no reply and no notice at all after an `@Claude` mention in a Slack group DM, and there are two known causes. Claude may not be in the group DM, in which case the fix is to start a new group DM that includes Claude. Or the workspace uses the earlier Claude in Slack, and an admin needs to be asked to move the workspace to Claude Tag.